**Q: How do I put a service account into one of our workspaces through the API?**

The Claude API has an endpoint for this, called Create Service Account Workspace Member. Send a POST request to `/v1/organizations/workspaces/{workspace_id}/service_accounts`, where the `workspace_id` path parameter is the ID of the workspace that the service account should join. The request names the service account and the `workspace_role` that it should hold in that workspace, and the call adds it with that role.

```
POST https://api.anthropic.com/v1/organizations/workspaces/{workspace_id}/service_accounts
```

Authentication needs an OAuth access token with the `org:admin` scope, and an Admin API key is not accepted. The call also fails for archived resources: an archived workspace returns 400, and an archived service account is rejected.